**`DlpWebhookBlockedError` after moving to port 8443**

*What blocked us, and is the breaker about to trip?*

Claude Enterprise Inference hooks need your AI security server at an `https://` URL on port 443. `DlpWebhookBlockedError` (category `webhook_error`) means the URL isn't that, or can't be parsed, so no request was sent. It doesn't count toward the circuit breaker, which stops enforcement after sustained failures attributable to your server.

Two other errors don't count either. `DlpWebhookTransportError` (`webhook_error`) is a failed or dropped connection: the hostname didn't resolve or resolved to a private address, the connection was refused or reset, the TLS handshake failed, or Anthropic had a network problem. `DlpWebhookRelayError` (`relay_error`) is a failure inside Anthropic's systems, usually without contacting your server.